`betaresumption.WithResumes` and `ResumeIf` are client helpers in the Anthropic Go SDK that continue a turn that stops early. Version 2.27.0 added them on 2026-12-22. That release also changed threads and tool runners so that they resume stopped turns, and it introduced resumption support on the API side through the `resumption-2026-10-08` beta.